Lucas runs a small newsletter about cycling gear. Every week he looks up product news by hand and pastes the results into a script that calls the Claude Messages API (`POST /v1/messages`). He would rather have the model do the looking up.

The web search tool fits this job. Lucas declares it in the request's `tools` array with `type: "web_search_20250305"` and `name: "web_search"`:

```json
[{"type": "web_search_20250305", "name": "web_search"}]
```

The name `web_search` is how the model calls the tool and how it shows up in `tool_use` blocks. Everything else on this tool version is optional: `allowed_callers`, `allowed_domains`, `blocked_domains`, `cache_control`, `defer_loading`, `max_uses`, `strict` and `user_location`. Lucas can start with the two-field entry and later add `max_uses` to cap how many times the tool is used in a request.